Two symptoms in Anthropic TypeScript SDK logs trace back to the choice of logger. When log lines carry message text but no HTTP headers or bodies, the logger may be one, such as pino, that outputs nothing except that text. When headers and bodies do show up but `messages` reads `[Array]`, Node.js or Bun has abbreviated a nested value. That second pattern comes from the SDK's default logger, `globalThis.console`, running on either of those runtimes.